A meal-kit company's chat bot announces each menu-planning run, and the developer wants every announcement to carry a clickable link for looking into that run. He has been pasting raw response JSON into the channel as a stopgap.

Each session in Claude Managed Agents (beta `managed-agents-2026-04-01`) has a trace at an address that the bot can assemble itself. `POST /v1/sessions` returns an `id` such as `sesn_abc123`, and that ID goes at the end of a fixed path:

```
https://platform.claude.com/workspaces/default/agents/sessions/sesn_abc123
```

One segment depends on the API key. `default` is correct when the key belongs to the Default workspace. The meal-kit team created its key in a different workspace, so the bot has to replace `default` with that workspace's ID. A link template needs two slots in that case: the workspace ID and the session ID.